Requests to `/v1/sessions`, `/v1/environments` and `/v1/agents` fall under a data handling rule that does not change with the Claude Managed Agents (beta) feature being used. Setting a strict permission policy such as `always_ask`, which makes each tool call wait for approval, leaves the rule as it is, since permission policies are covered like every other sub-feature. The rule is that Managed Agents is not eligible for HIPAA.